**Two routes to Anthropic Economic Index data: the Claude connector and the full datasets**

Anthropic offers two ways to reach the data in the Anthropic Economic Index, its measure of how AI is actually being used in the economy. One is a connector for Claude, and the other is the set of full datasets on Anthropic's website.

| | Claude connector | Full datasets |
|---|---|---|
| Where it is | In claude.ai | On Anthropic's website |
| What it offers | The index's data, reached by asking Claude in plain language | The complete datasets, freely available |

**When the connector fits.** The connector suits a person who has a specific question and wants to put it in ordinary words. Anthropic's examples are questions such as which occupations use AI the most, or what kinds of tasks teachers use Claude for. Someone curious about teachers' use of Claude can ask exactly that, without downloading a dataset and without writing analysis code.

**When the datasets fit.** A person who wants the data itself, for instance to write their own analysis, can go to Anthropic's website. Anthropic states that the full datasets stay freely available there, so the arrival of the connector added a route and left the existing one open.

The two routes can be used together. A reader might ask Claude which occupations use AI the most, then open the full datasets to work with the data directly.